Getting an untrusted file out of the place where Claude reads it as an instruction, in a conversation already under way, costs the earlier reasoning: moving text from `system` or the opening message invalidates all prior thinking. The move is therefore paired with deleting all earlier `thinking` and `redacted_thinking` blocks. The deletion happens a single time, at a point between tool rounds, and is kept on record, which makes it a recorded strip.